**Large skill stuck on "Not reviewed" and Retry doesn't help**

*Q: My skill is close to 1 MB. In Claude Desktop on third-party (3P) it says Not reviewed, and clicking Retry changes nothing. What's going on?*

One possible cause is request length. **Not reviewed** means that skill scanning produced no result, so you can't use the version you saved. A 1 MB skill or plugin can exceed 200K tokens, so scanning it relies on the 1M-token context window of the scanning model, such as Claude Opus 5.5 or Claude Sonnet 5.5. If your organization's provider or gateway rejects requests that long, the scan fails, and **Retry** fails identically.

Before Claude Desktop 20.10192.0, you then can't return to the earlier version of a skill that you edited. Ask your administrator whether requests over 200K tokens are accepted.